`IZoomVideoSDKAudioSettingHelper`, `IZoomVideoSDKVideoSettingHelper` and `IZoomVideoSDKShareSettingHelper` handle audio, video and share settings in the Zoom Video SDK for Linux. A fourth class in the Settings Helpers group, `IZoomVideoSDKTestAudioDeviceHelper`, is for audio device testing. The Zoom plugin's Linux API reference for Claude lists the devices themselves in a separate group: `IZoomVideoSDKCameraDevice` for a camera, `IZoomVideoSDKMicDevice` for a microphone, `IZoomVideoSDKSpeakerDevice` for a speaker, and `IVirtualBackgroundItem` for a virtual background item.